REVIEW.md in the anthropics/terraform-provider-anthropic repository lists five symptoms that a reviewer can use to describe what an existing user sees after a breaking change to the Anthropic Terraform provider. They are the validate or plan error, the state decode error, `# forces replacement`, a plan that is never clean, and a silent change at apply. Each one describes the break in Terraform's terms, and the finding states which of them the user meets.